# Questions about webhook TTLs from a coding agent's developer

The answers follow SEP-3415, the MCP Events Extension proposal (created 2026-10-05, status Final). A client suggests a webhook subscription's time to live (TTL) with `ttlMs` in `events/subscribe`, and the server grants one in `refreshBefore`.

**My agent follows one CI run and asked for a week. Why did it get an hour?**
A server that expects only short-lived subscribers of this kind can reasonably cap its grants at minutes to an hour. A grant SHOULD be at most the suggestion, because a longer one could leave the server delivering to an endpoint beyond the client's expected lifetime. A shorter grant fits that rule.

**I asked for a few seconds and received more. Is the server broken?**
No. A server MAY clamp an impractically short suggestion up to its minimum TTL as protection against refresh storms. This floor is the only sanctioned case of a grant that exceeds the suggestion.

**Which error do I catch when the server dislikes my `ttlMs`?**
There is none to catch, because TTL values have no rejection path. Clamping shows up in `refreshBefore`, and the client builds its refresh schedule from that value.

**What range is normal?**
Finite grants from a few minutes to about a day cover most deployments. Short TTLs cost refresh traffic, which scales as O(1/TTL) and stays negligible at reasonable values. Long TTLs cost storage and slower reclamation of abandoned subscriptions, which scale as O(TTL). The range is not a ceiling. A client may suggest more, and a server MAY honor the request.

**What if a subscription must last for months?**
Send `ttlMs: null`. A need that outlasts about a day is better expressed as an explicit no-expiry request than as a very long finite TTL.